**Q: Which parts of a Claude Tag domain entry response are OK to reuse as the body of an update? I'd like to let admins edit the JSON and save it.**

Reuse only `match` and `action`. A domain entry returned by the Claude Tag API (beta, Claude Enterprise organizations only) also holds `type`, `id`, `bundle_id`, `read_only`, `created_at`, and `updated_at`, and none of those belong in an update.

One field inside `match` must go as well: `match.condition`, an extra condition on the request written in Common Expression Language (CEL). It's `null` when the entry has no condition, and the API can't set it, so remove it before saving. C# and Go call it `Match.Condition`, and Rust calls it `request_match.condition`. An entry that does have a condition is read-only, and updating it returns `400` with `domain_read_only`.